**Q: I removed a git worktree from another terminal tab, and now `claude` won't start in the first tab. What happened?**

Your first shell is still in a directory that was deleted after it entered it. Claude Code can't read its working directory in that state, so it exits with code 1 before starting the session. Moving the directory has the same effect, and it happens in both interactive and non-interactive mode (such as `claude -p`). You'll see one of two messages:

```text
The current directory no longer exists (it was deleted or moved). Start Claude Code from an existing directory.
error: The current working directory was deleted, so that command didn't work
```

Both forms share one cause and one fix: change to a directory that exists and run `claude` again.